Asking how many tokens a prompt has on Claude is an incomplete question until a model is chosen. Claude models do not all split text into tokens the same way, so identical text has one size on Claude Sonnet 4.6 and another on Claude Mythos 5.1, which uses the newer tokenizer from Claude Opus 4.7. The token counting endpoint, `/v1/messages/count_tokens`, handles this by reading the request's `model` value and counting under that model's tokenizer. The `input_tokens` estimate that comes back describes the prompt for that tokenizer, not for every Claude model.